Raw bytes and a header dictionary are all that a Python endpoint needs to decide whether to wake a self-hosted Claude Managed Agents worker. The bytes are decoded and passed along as `client.beta.webhooks.unwrap(raw.decode(), headers=headers)`, which verifies the delivery and returns the event. When `event.data.type` equals `"session.status_run_started"`, the endpoint starts draining the work queue in a background task and answers `{"status": "accepted"}`. Every other event type gets `{"status": "ignored"}` and starts nothing. That logic fits in one coroutine, `async def handle(raw: bytes, headers: dict[str, str])`.